**Decision guide: plugin, prompt, project, skill or schedule for competitor analysis in Claude Cowork**

Claude Cowork offers several ways to run a competitive comparison. Choose by how much structure and repetition you need.

**You want a ready-made starting point.** Add the Marketing plugin and run `/competitive-brief`, which reads a competitor's public materials against your positioning and writes the comparison brief. The plugin's skills also cover drafting content, planning campaigns, holding brand voice and reporting on performance; `/campaign-plan`, for example, turns a goal into a draft campaign brief.

**Your admin manages plugins and this one isn't available yet.** Skip it. A plain prompt that describes the comparison works without the plugin.

**You return to the same competitor every quarter.** Create a project from your working folder, the folder on your machine that holds the source files. A project keeps the sources and instructions attached.

**You have your own standards for the output.** Save a custom skill. Tell Claude your rules, such as your deck template and matrix columns, then say:

```text
Make what we've done in this task so far into a skill called /competitor-comparison.
```

Review the result, and save it if Claude hasn't already done so.

**You want changes caught without starting the task yourself.** Create a scheduled task, either by asking Claude or by opening Scheduled in the sidebar. A run on the 1st of each month can call `/competitor-comparison` to re-read the competitor's public pages, refresh the Excel matrix and draft a summary of what changed. If the task uses a folder on your computer, that computer must be on and awake with the Claude desktop app open.